**Which surfaces were classified on a given day**

On 2026-05-31, connector tool calls were being classified for Claude in Office (since 2026-05-29) and Claude Code (since 2026-05-30), but not yet for claude.ai, which starts on 2026-06-01, or Cowork, which starts on 2026-06-02. Coverage runs forward only from each surface's date. Cowork has one more wrinkle: clients older than annotation forwarding have their calls counted in `unclassified_call_count`. These dates apply to the read/write classification fields, including `read_call_count` and `write_call_count`, that Claude Enterprise organizations read from the Claude API's `GET /v1/organizations/analytics/connectors` using a `read:analytics` key.